**Errata for our internal Claude Platform wiki**

Several statements on the onboarding page about workspaces, the divisions of our Claude Platform organization, were wrong. The corrections are below.

**Was:** "Only Workspace Admins can create API keys."
**Now:** Workspace Admins, Workspace Developers and Workspace Limited Developers can all create keys in their workspace. The two types open to them are personal keys and legacy workspace keys.

**Was:** "Key creation works the same in every workspace."
**Now:** The Claude Code workspace is an exception. Claude Code mints a per-user key there at sign-in, and keys can't be created in it manually from the Claude Console.

**Was:** "Ask for a higher workspace role if you need a service account key."
**Now:** A member's organization role determines whether they can create service account keys. The same holds for keys for the default workspace and keys scoped to the organization.

**Was:** "New workspaces are created from the Members page."
**Now:** Creation and management happen on the Workspaces page, `platform.claude.com/settings/workspaces`, and creating one takes an organization admin. **Create workspace** leads to `platform.claude.com/settings/workspaces/new`, which asks for a name and an identifying color. A final click on **Create workspace** completes it.

**Was:** "Set the workspace's spend and rate limits together on one screen."
**Now:** The Console has one page for a workspace's spend limits and a different page for its rate limits. Plan on both when a new workspace needs both kinds of limit.